Strict mode, the structured outputs option that a Claude API tool turns on with `strict: true`, is incompatible with programmatic tool calling. In programmatic tool calling, Claude writes code in a code execution container (tool version `code_execution_20260120` or later), and that code invokes your tools without a model round trip for each call. A tool that carries `strict: true` is not supported in that setup, so Claude's code cannot be the one calling it. Check each definition for the flag before listing a code execution version in its `allowed_callers` field.